**Q: I assumed `speaking-while-muted` in the Zoom Video SDK for Web passes along an audio level. True?**

No. `speaking-while-muted` fires when speaking while muted is detected, and it has no payload. The same goes for `auto-play-audio-failed`, which fires when the browser blocks audio autoplay and also passes nothing to the handler. A numeric `level` comes from a different event, `current-audio-level-change`, which fires when the local audio level changes. The events reference in the partner-built Zoom plugin for Claude, in Anthropic's knowledge-work-plugins repository, gives these three signatures:

```typescript
client.on('speaking-while-muted', () => {});

client.on('auto-play-audio-failed', () => {});

client.on('current-audio-level-change', (payload: {
  level: number;
}) => {});
```